To link a Claude Team or Enterprise organization to Benchling data, an Organization Owner needs a Server URL from Benchling. The owner opens Admin settings > Connectors, clicks "Browse connectors", picks "Benchling", and clicks "Add to your team". A link provided there leads to the Server URL, which is pasted into the field before clicking "Continue". This adds the Benchling connector, which requires a tenant with Benchling AI (Deep Research) and remote MCP enabled, along with V3 API access including the AI Agents endpoint.